# Case log: the missing Encryption key field in a Legacy ZDR organization

An Organization Admin on Claude Platform had already added and verified a Google Cloud KMS key as a customer-managed encryption key (CMEK). The organization operates with legacy zero data retention (Legacy ZDR). This log records the attach session.

**10:02.** The admin opened `platform.claude.com/data-controls/retention#encryption-keys` in the Claude Console to confirm the key was listed, and saw no **Encryption keys** section. Selecting **Organization** in the dropdown menu at the top of the Data retention page brought it up, with the key in the list.

**10:05.** The admin chose the target workspace from the top dropdown. There was no **Encryption key** field. That is expected under Legacy ZDR: the field is revealed by selecting **Standard data retention** after the workspace has been chosen.

**10:08.** With **Standard data retention** selected, **Encryption key** appeared. The admin paused to recheck the workspace name, because an attachment is final. A key stays with its workspace and can't be exchanged for another, and if it is ever deleted, Anthropic has no way to recover the data it protects.

**10:11.** The admin selected the key and clicked **Save**. Every attachment requires ticking the checkbox that confirms the CMEK documentation was read and clicking **Confirm**. A Legacy ZDR organization has one more click after **Save**: **Accept** on the data retention terms. The admin completed both.

**10:12.** The Console displayed **Workspace settings updated.**

**Follow-up.** The admin asked the Google Cloud team to watch Cloud Logging. Anthropic's calls to the key show in the cloud provider's audit log once the key takes effect, provided that Cloud KMS Data Access audit logs (Data Read and Data Write) are turned on.